**Signing in to Claude Code when API keys aren't allowed**

Members of an organization that forbids API keys can still sign in to Claude Code through Anthropic Console. The 2.1.243 release (August 25, 2026) introduced a sign-in that needs no key, while keeping API key creation available next to it. To use it, run `/login`, choose Anthropic Console, and pick the recommended option, "Sign in with your Console account".